The first confirmation of a custom tool call is what the Claude Managed Agents SDK session tool runner acts on, and the runner doesn't consider who sent it. The runner (Python, TypeScript, Go) executes custom tools in your application, and a confirmation is the `user.tool_confirmation` event that answers an `ask` call. An agent with access to your API credentials could therefore approve its own call. Keep those credentials out of the agent's reach.